**Labels on the custom model entry in Claude Code's `/model` picker**

A description reading `Custom model (<model-id>)` in the Claude Code `/model` picker is the default text for a custom model entry, and `ANTHROPIC_CUSTOM_MODEL_OPTION_DESCRIPTION` replaces it. The entry's title has a fallback as well: Claude Code displays the model's name for an ID that it recognizes and the model ID itself for one that it doesn't. To show a name of your own there, set the environment variable `ANTHROPIC_CUSTOM_MODEL_OPTION_NAME`.